The Figma MCP server, the Figma connector in the Claude marketplace, works with Code Connect. From Code Connect information it derives the components that already exist and informs AI agents about them. According to the connector's listing, this boosts output quality because the user's actual components get reused. The feature appears there under the heading "Code smarter with Code Connect."